# Design Note: The SPIRE OIDC Discovery Provider in Claude API Federation

## Purpose

Anthropic's Workload Identity Federation (WIF) validates the signed tokens that workloads present to authenticate to the Claude API. SPIRE, the reference implementation of the SPIFFE identity standard, issues such tokens as JWT-SVIDs. The SPIRE OIDC Discovery Provider links a SPIRE trust domain to standard OIDC.

## What the provider publishes

The provider is a standalone helper that serves two things:

- the discovery document at `/.well-known/openid-configuration`
- a JSON Web Key Set (JWKS) endpoint for the trust domain's JWT signing keys

While it runs, a JWT-SVID validates the way any other OIDC token does.

## One URL in three places

A federation issuer in `discovery` mode has Anthropic read the discovery document from a public HTTPS URL. That URL is registered as the issuer's `issuer_url`, and the `iss` claim of each JWT-SVID has to carry the same value. SPIRE Server's `jwt_issuer` setting produces that claim, and the provider's `domains` list names the matching host:

```text
# server.conf
server {
    jwt_issuer = "https://oidc-discovery.prod.example.com"
}

# oidc-discovery-provider.conf
domains = ["oidc-discovery.prod.example.com"]
```

## Authentication flow

1. The discovery URL is registered as a federation issuer.
2. A federation rule matches the workload's SPIFFE ID.
3. The workload presents its JWT-SVID at Anthropic's token-exchange endpoint.

## Alternative

The `inline` mode does not rely on a public discovery endpoint. The JWKS is exported and registered directly with Anthropic, and `iss` must still equal the registered `issuer_url`.